An advisor named Glen has a call about one retirement account only. The client's spouse and their other accounts are not on the agenda, and he does not want a briefing on the whole family.

The `pre-meeting` skill in Anthropic's Claude for Financial Advisors plugin tells Claude to "take the advisor's grain literally", meaning the level of detail the advisor names. A household and a single account are both valid subjects for the prep document. In the skill's own example, "The Harrington IRA" means that account, and "the Harringtons" means the household.

The rule runs in both directions. Claude is not to silently widen a named account to its household, and it is not to narrow a household to one account. Glen gets the scope he wants by naming the account in his request, and he would name the family instead for a full household review.